Claude Dashboards and Claude Motion entered beta with different plan availability. According to Anthropic's announcement of October 8, 2026, Claude Dashboards, which builds dashboards that stay current with connected data, was in beta on paid plans. Claude Motion, which makes animated explainers as editable code, was in beta on Team and Enterprise plans.